**When an MCP request needs more input**

Sometimes a Model Context Protocol (MCP) request needs additional input from the client. Under protocol version 2026-07-28, the client then receives a result holding an `InputRequiredResult` object. The client follows the instructions in that object, provides the additional input, and retries the original request. A client recognizes this case by the result type, which is `"input_required"` rather than `"complete"`, the value used for final content.